How should a nested YAML option be spelled as an environment variable? A developer of a ferry-timetable agent guesses `CMA_LOGGING_LEVEL` and wants to confirm it before using it.

The guess is one underscore short. In self-hosted Claude Managed Agents, each dot in a setting's key marks a level of nesting in the YAML settings file. The variable name is `CMA_`, then the key in capitals, with every dot replaced by two underscores:

```
server.addr            CMA_SERVER__ADDR
logging.level          CMA_LOGGING__LEVEL
health.check_interval  CMA_HEALTH__CHECK_INTERVAL
```

So `server.addr`, the `addr` key in the `server` section, becomes `CMA_SERVER__ADDR`. Most settings have a variable, but one labeled "File only" has none. On the Docker Compose stack, a setting that belongs in the file should stay there unless Anthropic's instructions say otherwise, because `docker compose up` can fail if the file depends on it.